Forty people in a hospital supplier's finance group want Claude in their spreadsheets, and Graham, the Microsoft 365 administrator, does not want to walk each person through an install. He would rather push it out once, starting with the finance group alone.

Organization admins can deploy Claude for Excel centrally through the Microsoft 365 Admin Center:

1. Go to Settings, Org Settings, User owned apps and services, and turn on "Let users access the Office Store".
2. Go to Settings, Integrated apps, Add-ins.
3. Search for "Claude for Microsoft 365" in Microsoft AppSource.
4. Assign the add-in to the organization or to specific users or groups.

Graham picks the finance group in the last step. If his admin role is activated through Microsoft Entra Privileged Identity Management, deployment fails, and he needs an account with the role permanently active.